Set Plugin Installation Setting is a Claude API endpoint that sets or changes an organization-owned Plugin's installation setting, either for the whole organization or for one RBAC Group. Installation settings say which members a Plugin is for. The endpoint uses the `POST` method, and its path contains both a `plugin_id` and a `target`:

```
POST /v1/organizations/plugins/{plugin_id}/installation_settings/{target}
```